**Japanese companies and cloud partners at Code with Claude Tokyo, compared**

Two groups of outside organizations held their own sessions on the agenda of Anthropic's Code with Claude event in Tokyo: six Japanese companies and three cloud partners. All nine of these sessions were listed as presented in Japanese. They sat within a single-day program that began with check-in and breakfast at 08:00, ended with a reception from 18:00 to 20:00, and ran a main stage, a breakout stage and workshops side by side.

| | Japanese companies | Cloud partners |
|---|---|---|
| Organizations | Rakuten Group, Mizuho Financial Group, Nomura Research Institute (NRI), CyberAgent / MG-DX, freee, Mercari | AWS, Microsoft, Google Cloud |
| Main stage | Rakuten, Mizuho, NRI | None |
| Breakout stage | CyberAgent / MG-DX, freee, Mercari | Google Cloud |
| Workshops | None | AWS, Microsoft |

The company talks covered organizations, development processes, products and model choice. Rakuten's title was "Rakuten's AI-nization: Autonomy × empowerment". Mizuho's session concerned building an AI-native engineering organization, and NRI's concerned how it picks models using business-task benchmarks in a continuous eval loop. CyberAgent / MG-DX took up the shift from "AI-assisted" to "AI-delegated" development, freee's title began "Rebuilding SaaS for AI", and Mercari's subject was its move toward human-on-the-loop, AI-native software development.

Each cloud partner's title paired Claude with that partner's platform. AWS offered "AI with Claude on AWS: From code to orchestration", Microsoft offered "Build AI agents using Claude in Microsoft Foundry", and Google Cloud offered "Building with Claude on Google Cloud".